An inspector is sure a weld looks wrong but can't find any drawing note or spec that says so. He asks Claude to just put down a typical tolerance so the report can go out.

Under the `ncr-writeup` skill in Anthropic's Claude for Manufacturing plugin, Claude is told not to do that. The skill writes nonconformance reports (NCRs) and instructs Claude never to assert or invent a requirement it cannot locate. A requirement comes from a drawing, a spec, a standard clause or a customer purchase order (PO) flow-down. If none can be located, Claude flags the NCR as blocking and says what was searched. Its quick start puts it this way: "Cannot locate one? Flag blocking. Never invent one". The skill calls the requirement the field the whole chain gates on, and describes blocking as a normal, correct outcome.